**Updating instructions partway through a cached conversation**

*Twenty turns in, my app needs to give Claude a new rule. I was going to rewrite `system` and resend. Any downside?*

There is one if you use prompt caching on the Claude API. The `system` field has already been sent, and editing anything already sent can restart the cache, so the prefix (the earlier content that calls were reusing) may have to be processed again and the first token arrives later.

Append a mid-conversation system message instead. This is a system instruction added at the current point in the conversation, after the existing history. Because it adds to the end rather than changing what came before, the history stays append-only and your new rule arrives without restarting the cache.